"We never set anything to ask every time, so we can skip the sign-off code." That was the reasoning behind a florist's wholesale-ordering agent, until one run sat waiting partway through a supplier comparison.

A tool call in Claude Managed Agents pauses for the client's decision in two cases. One is `always_ask`. The other is `auto` with no determination. The florist's team had planned for the first case only, and the second leaves a call waiting in the same way.

Either pause is answered with a tool confirmation event, a message from the client that identifies the paused call and allows or denies it. In the Anthropic Java SDK, with `toolUseId` holding that call's ID:

```java
client.beta().sessions().events().send(session.id(), EventSendParams.builder()
    .addEvent(BetaManagedAgentsUserToolConfirmationEventParams.builder()
        .toolUseId(toolUseId)
        .result(BetaManagedAgentsUserToolConfirmationEventParams.Result.ALLOW)
        .build())
    .build());
```

Use `Result.DENY` when no person is watching the run.